An electrical contractor agreed terms with a new hire over the phone and now has to put them in writing. He wants to check the hire's license first and start with a trial period, and he is not sure what else belongs in the document.

The hiring-screener skill, part of Anthropic's Small Business plugin, sets out what an offer letter states: the role, start date, pay, classification, reporting line, and any conditions. Classification means employee or contractor, and exempt or non-exempt. The reporting line says who the hire reports to. The conditions that the skill names are a background check, license verification and a probation period.

The contractor's license check and trial period go into the letter as conditions, beside the other five items. He approves the exact document and its recipient before it goes anywhere.